Each Monday, a community running club's C# admin tool should ask Claude for a one-paragraph motivational note and paste the finished text into an email. Nobody watches it being written, so the volunteer coder wants a single request that comes back with the whole reply.

The non-streaming `client.Messages.Create` method of the Anthropic C# SDK fits. It takes a `MessageCreateParams` object, filled here with three properties: `MaxTokens`, the `Messages` list holding one `UserMessageParam`, and the `Model`, given as `Model.ClaudeOpus5_6`.

```csharp
using Anthropic;
using Anthropic.Models.Messages;

AnthropicClient client = new();

MessageCreateParams parameters = new()
{
    MaxTokens = 1024,
    Messages = [new UserMessageParam { Content = "Write a short motivational note for a running club." }],
    Model = Model.ClaudeOpus5_6,
};

var message = await client.Messages.Create(parameters);
```

The call is awaited, and `message` then holds Claude's full response. Both `using` lines belong at the top of the file.